After each client workshop, a leadership coach ends up with a meeting transcript, a few voice notes and a half-finished document. The material would make good posts, but reshaping it and copying it to each network takes time he rarely has.

With Typefully, a social media scheduler listed on Claude's marketplace, connected to Claude, he can hand off both chores. The Typefully listing says a user can ask Claude to turn ideas, docs, voice notes, and meeting transcripts into drafts. It also says Claude can draft tweets, threads, and posts and then cross-post them on each platform. The coach might ask Claude to make a thread from the latest transcript and cross-post it to X (Twitter) and LinkedIn. Each draft lands in Typefully for his review, and nothing goes live immediately unless he explicitly confirms it.